Skill and plugin security scanning on the Claude Enterprise plan covers what members add for their own use. Each new version of a skill or plugin that a member uploads or edits for themselves is scanned, such as a skill for formatting a team's weekly report. Skills that members save with Claude are scanned at every save, for the members whose uploads are scanned. An organization that uses custom roles can choose which members those are.